The Braze connector for Claude covers catalogs as one of its 16 categories of Braze tools. Three catalog tools appear on its marketplace listing:

```
get_catalogs
get_catalog_items
get_catalog_item
```

Two of the names differ only by a final "s": `get_catalog_items` is plural and `get_catalog_item` is singular. Catalogs are not named in the connector's limited write support.